Programmatic tool calling draws on Claude's training on large amounts of code by exposing each tool as a Python function that a script can call. On supported models such as Claude Opus 5.6, chained calls, loops and conditionals become ordinary control flow in place of model round trips. The script filters or aggregates large tool outputs, or writes them to files, and just the final output enters the context window. The Claude API feature requires code execution tool version `code_execution_20260120` or later.